`tunnel.id`, `tunnel.domain`, and `tunnel.connectTokenSecret` are the Helm values to update when you keep your values file for a tunnel that replaces a compromised MCP tunnel in Claude Enterprise. Change the first two to the new tunnel's ID and domain, and set the third to the Secret of the new connect token. Make the edits after the Owner creates the new tunnel and before you install.